Could a malformed reply trigger a restocking order? A vending-machine operator's developer asks this before launch.

On models later than Claude 5.5, a response that doesn't match its schema (a rare event) can stop with `schema_enforcement_failed`. The Claude SDK tool runner (beta) doesn't run that turn's tool calls, with four exceptions to audit:

1. SDK versions released before August 26, 2026, can run them, even an unfinished call. Use the latest version.
2. In Python and TypeScript, `generate_tool_call_response()` (`generateToolResponse()`) runs them. Call it only on `tool_use`.
3. In TypeScript and PHP, adding the turn as the last message with `pushMessages()` or `setMessagesParams()` runs them. Leave it out.
4. In Python and TypeScript, `run_tools_eagerly` (`runToolsEagerly`) can run a complete call before the turn stops. Keep it off for tools with side effects.